**Avoiding deletion of other people's Kubernetes objects**

In a namespace shared with others, deleting by a broad label selector takes colleagues' work with it. To prevent that, a Claude Code session running binder design jobs names everything `<run-id>-<step>-<suffix>`, applies the labels `app=binder-design,run=<run-id>`, checks which objects have both labels for the current run, and deletes only by exact name. A single broad label is never enough grounds for removal, and nothing is removed across namespaces. This is the rule "Name, label, and remove narrowly" from Binder Gauntlet's cluster guide in Anthropic's anthropics/life-sciences repository.